# Letter to a new teammate: where tool traffic lives in a Claude API conversation

Welcome aboard. Before you open our agent code, learn the message layout, because people who come from other APIs often search for a role named `tool` or `function`. The Claude API has neither. Tool use is built into the ordinary `user` and `assistant` messages.

A message's content is an array, and the array can hold `text`, `image`, `tool_use` and `tool_result` blocks. When Claude calls a tool, the call is a `tool_use` block in an `assistant` message, alongside whatever Claude wrote. When our code runs a client tool (a tool that the application executes itself), the outcome goes back as a `tool_result` block in a message whose role is `user`.

Failures take the same route. Our agent runs on `claude-opus-5-6`, and this is the JSON we send when the weather backend is down:

```json
{
  "role": "user",
  "content": [
    {
      "type": "tool_result",
      "tool_use_id": "toolu_01A09q90qw90lq917835lq9",
      "content": "ConnectionError: the weather service API is not available (HTTP 500)",
      "is_error": true
    }
  ]
}
```

Copy `tool_use_id` from the `id` of the `tool_use` block that you are answering. The error message itself belongs in `content`, and `is_error` marks the result as a failure.

One request about wording: please never ship `"failed"` as the whole message. It gives the model nothing to act on, so it has to guess. Write down what broke and what the next step should be. `"Rate limit exceeded. Retry after 60 seconds."` does both, and that context is what lets Claude recover or change course.